`Read(//data/**)` is a `Read` rule that, passed to `--allow-tools`, pre-approves reads under the folder `/data` in `claude plugin eval` runs of a Claude Code plugin (v2.1.269 or later). The rule needs the leading `//`.

```bash
claude plugin eval . --allow-tools "Read(//data/**)"
```

On native Windows, the matching grant for `C:\data` is `Read(//c/data/**)`. Listing `Read`, `Glob`, or `Grep` alone doesn't pre-approve every path on your machine.